A seed and fertilizer supplier wants one small script to handle the whole life of its crop-advice add-on, from first upload to retirement. Its Claude Enterprise organization can do this through the five plugin endpoints of the Plugins API, using an Enterprise Admin API key:

```
GET    /v1/organizations/plugins               list plugins
POST   /v1/organizations/plugins               upload a new plugin
GET    /v1/organizations/plugins/{plugin_id}   look one up
POST   /v1/organizations/plugins/{plugin_id}   choose the served version
DELETE /v1/organizations/plugins/{plugin_id}   delete one
```

The two `POST` calls are easy to confuse. Without an ID, the call uploads a new plugin. With an ID, it selects the version that members are served, which is how the script promotes a release before planting season or rolls back to an earlier one. The `GET` calls accept the `read:plugins` scope, while `POST` and `DELETE` accept `write:plugins`.